**Which MCP tunnel secrets would hurt most if they leaked?**

Guard two in particular: the tunnel token and your TLS private keys. MCP tunnels on Claude Platform, a research preview, carry traffic from Anthropic to a proxy in your network, which terminates the inner TLS connection and routes requests to your private Model Context Protocol (MCP) servers. An attacker holding the tunnel token **and** one of your TLS private keys could impersonate that proxy and read MCP request payloads. Treat each as a high-value secret. Securing them is your organization's job under the shared responsibility model, as is telling Anthropic when you suspect a breach.